**My company has Claude Enterprise. Does that mean everyone here can run Claude Code cloud sessions?**

Not automatically. On Enterprise, access depends on the seat type: cloud sessions are available to users who have premium seats or Chat + Claude Code seats. Find out which kind of seat you've been assigned before you plan around the feature.

Outside Enterprise, cloud sessions come with the Pro, Max, Ultra, and Team plans. A cloud session runs Claude Code in a cloud VM from a fresh clone of your repository, rather than on your own computer, and it continues after you close your laptop.